Tool access modes, which govern how connectors (connected services) load into a Claude conversation, are available for all users. They can be used on Claude, on Cowork, on Claude Desktop, and on Claude Mobile, where both iOS and Android are covered. The modes on offer are Auto, Always available, and On demand, with Auto as the default.